# Architecture decision record: keeping transcripts in our own database

**Context.** Our analytics team wants each Claude Managed Agents session transcript, which is the session's history, stored in a database that we run. Our model calls are planned to go through Amazon Bedrock.

**Options considered.**

- *Self-hosted sandboxes.* We would host only the sandboxes, and Anthropic would run the rest. Anthropic would store transcripts until we delete them, and legacy zero data retention (Legacy ZDR) doesn't cover those transcripts.
- *Self-hosted Claude Managed Agents.* We would run the server, its database, and the sandboxes, and we would store transcripts ourselves. Access is requested through our Anthropic account team.

**Decision.** We chose self-hosted Claude Managed Agents.

**Consequences.**

1. We must set up a database. By default the server has none and holds agents, sessions, and session history in memory, where a restart erases them.
2. Storing transcripts ourselves doesn't keep conversations inside our network. Model calls carry the conversation to the inference provider, the service that answers those calls.
3. On Amazon Bedrock, our agreement with that cloud provider governs the calls, data retention terms included. Claude Models on Google Cloud (Google managed) would follow the same pattern with that provider's agreement.
4. A move to Microsoft Foundry would put the calls under Anthropic's data use terms, in either hosting option, and Microsoft's terms would also apply to our use of Foundry.
5. A model gateway would bring the terms of whichever provider it sends the calls to.
6. Some models have their own data retention requirement, which applies wherever they're offered, so we check it whenever we select a model.